**Going back to an earlier plugin version**

An administrator who needs to return users of Claude Desktop on 3P to an older release of an organization plugin can do so without inventing a higher version number. Put the earlier files back in the plugin's folder under the system-wide `org-plugins/` directory and set the older, lower number. Claude Desktop delivers the change when each user next launches the app, lower number or not. The number lives in the `version` string of the plugin's `version.json`:

```json
{"version": "1.0.0"}
```